Writing the failure screen for a conference networking app, a designer drafts "Changed your mind? Tap Approve to continue" for anyone whose Claude account login comes back with `access_denied`. For some attendees, that prompt would loop forever.

With signing in with Claude, a Beta Service that can change, `access_denied` on the redirect means that the person either declined or can't approve the request. Some people can't approve any sign-in request. One example is a person who belongs only to Claude Enterprise organizations, where one of those organizations has verified their email domain.

The screen should explain that the sign-in didn't complete, avoid assuming that the attendee declined, and offer another way to log in. A line such as "Sign-in didn't finish. Continue with another method" works for both groups, provided that the app really has a second method.